`str_replace` versus `insert` is a choice between two ways of locating an edit in the Claude API memory tool, which stores Claude's files under `/memories` through your application. `str_replace` searches by text: `old_str` must appear verbatim and exactly once. `insert` works by position: `insert_line` names the line that the new text follows. Both change part of an existing file, and both should return a "file does not exist" error when the path is a directory.

```json
{"command": "str_replace", "path": "/memories/preferences.txt", "old_str": "Favorite color: blue", "new_str": "Favorite color: green"}
```

```json
{"command": "insert", "path": "/memories/todo.txt", "insert_line": 2, "insert_text": "- Review memory tool documentation\n"}
```